End customers or your own company: that distinction decides how you begin when you want zero data retention for Claude on Amazon Bedrock. Internal use begins with a question to your Anthropic account team about how to start. Offering it to end customers comes with a dedicated procedure, "Set up ZDR for your end customers", where ZDR abbreviates zero data retention. Both differ from the usual way of linking a cloud account to Anthropic, because the link is started from AWS.